**Resumable Messages (beta) and `max_tokens` truncation**

Resumable Messages is a beta feature of the Claude Messages API under which one turn can span several requests. When a request enables it, the response `content` leaves out the incomplete block. That matters for a common way of handling the `max_tokens` stop reason, in which code gathers the text so far and asks Claude to continue. Under Resumable Messages, that pattern can lose text, so follow the feature's own steps for resuming a turn.